Every entry in a Claude Message Batch pairs an identifier chosen by the developer with the parameters of a Messages API call, such as the model, `max_tokens` and messages. In Python, the shape is `Request(custom_id=..., params=MessageCreateParamsNonStreaming(...))`. The outer wrapper, `Request`, is imported from `anthropic.types.messages.batch_create_params`. The inner parameter type, `MessageCreateParamsNonStreaming`, comes from `anthropic.types.message_create_params` in the same Anthropic Python SDK.

```python
from anthropic.types.messages.batch_create_params import Request
from anthropic.types.message_create_params import MessageCreateParamsNonStreaming
```